Two tickets land on the same morning for the on-call developer of a recipe-scaling app that calls Claude Models on Google Cloud (Anthropic managed), the Claude API that Anthropic runs and that a customer reaches through a Google Cloud project. Finance wants a charge explained. Separately, some requests are failing with an API error. The developer's habit is to paste everything into one message and send it to a single vendor.

Support for this offering has two owners, so the two problems travel separately:

- **Google Cloud Support** covers the Google Cloud account, access, and billing. The unexplained charge belongs there: https://cloud.google.com/support
- **Anthropic Support** covers Claude itself, which includes models, API errors, and rate limits. The failing requests belong there: https://support.claude.com/en/articles/9015913-how-to-get-support

To sort a later ticket, the developer asks whether it concerns the account, who can get in, or the bill, or whether it concerns Claude.